Plain text is all that comes back in this case: a developer asks Claude Sonnet 5.5 to classify a support ticket through the Messages API, defines no tools, and has up-front reasoning switched off. The model replies with a label such as `billing`, and the response holds only text. Two conditions produce that outcome together. The request includes no tools, and its `thinking.type` is `"between_tools"`, the thinking-off value for Claude Sonnet 5.5, which works at `high` effort or lower.